**Q: Switched to Claude Sonnet 5.6 because it's labeled "Fast", yet some calls still drag. Is the label wrong?**

The label compares models within the current Claude lineup; it doesn't promise a response time. Claude Haiku 5.5 is rated Fastest, Claude Sonnet 5.6 Fast, and both Claude Opus 5.6 and Claude Fable 5.2 Moderate. The latency of a particular call depends on prompt length, output length and thinking effort, so compare those three things between your slow and quick requests.

Claude Sonnet 5.6 is positioned as the best combination of speed and intelligence. If the slow calls are high-volume classification, extraction or routing, Claude Haiku 5.5 is the model intended for that latency-sensitive work.